Two teams at a podcast-hosting company want to run agents on AWS. The Python team already has the SDK installed for Claude in Amazon Bedrock and is searching for an additional package to add. The other team writes its transcoding service without any Anthropic SDK and asks whether plain HTTP calls are possible.

No extra package is needed. The packages used for Claude in Amazon Bedrock also contain the client for Claude Managed Agents on Amazon Bedrock, which is in beta. A new project installs the latest SDK version with the same commands, and a project that has the SDK upgrades it through its package manager. In Python, the client is `AnthropicBedrock`.

The second team can call the REST API directly. Its reference is linked from AWS's guide to Claude Managed Agents at https://docs.aws.amazon.com/bedrock/latest/userguide/claude-managed-agents-bedrock.html.